Ratings, research and information on public and private companies become accessible directly where customers are innovating through a partnership with Anthropic, according to the company that holds this data. It said a semantic layer enriches the data, while Model Context Protocol (MCP) servers and Smart APIs deliver it. The company is Moody's, which refers to these as its GenAI-ready data offerings.